A fellow preparing his first multi-site protocol would like sample wording for the passage on site oversight. Section 10.1.7 of the NIH/FDA clinical trial protocol template in Anthropic's clinical-trial-protocol skill supplies two alternative example texts, separated by "OR." One is for trials using a separate clinical monitoring plan (CMP), and the other is for trials without one, where the detailed description goes straight into the protocol. Each ends with a statement on independent audits. Without a CMP it reads: "Independent audits <will/will not> be conducted by <insert text> to ensure monitoring practices are performed consistently across all participating sites." The CMP version extends that sentence with "and that monitors are following the CMP." He picks the matching version, fills the angle-bracket placeholders, customizes it as needed, and deletes the other.